After a weekend upgrade of its self-managed Kubernetes cluster, a travel agency's itinerary builder stopped reaching the Claude API. No application code changed, yet token exchanges now fail with a signature error.

The agency uses Workload Identity Federation (WIF) on Claude Platform, and its federation issuer, Anthropic's record of the cluster as token signer, holds `inline` JWKS keys that were pasted in by hand. With `inline` keys, updating the issuer when the cluster rotates its service account signing key is the agency's responsibility. Rotation is rare and typically happens only during cluster upgrades, which matches the timing here. Exchanges keep failing until the new JWKS is pushed.

The developer refetches the keys from inside the cluster:

```bash
kubectl get --raw /openid/v1/jwks
```

She then updates the issuer with the contents of the returned `keys` array.